**Moving from mock incidents to real GitHub integration**

Someone who has finished the SRE agent breakout of Anthropic's `agent-sdk-workshop` has worked with mock service status, alerts, metrics, runbooks and post-mortems. For a follow-up that integrates with GitHub for real, the workshop points to the cookbook. In the `anthropics/claude-cookbooks` repository, the `claude_agent_sdk` directory holds the recommended example, which is named `observability_agent`.